The `configs` list on an `agent_toolset_20260401` entry toggles individual built-in tools of a Claude Managed Agents agent. Each item identifies a tool by `name` and sets `enabled` for it. The Python entry below disables `web_fetch` and `web_search`, which should be turned on only when the job as described needs the web.

```python
{
    "type": "agent_toolset_20260401",
    "default_config": {"permission_policy": {"type": "auto"}},
    "configs": [
        {"name": "web_fetch", "enabled": False},
        {"name": "web_search", "enabled": False},
    ],
}
```